Gwen administers Claude Enterprise for a publishing house. Her CFO wants a spreadsheet, her data team wants to pull numbers into their own reporting, and editors keep asking how much they personally have spent.

Anthropic's webinar on Claude Enterprise cost controls lists six tools for tracking and reporting. The analytics dashboard is one, and Analytics Chat gives natural language answers about cost. Admins can let members see their own spend, which covers the editors. The spend report CSV export gives the CFO a file. The Analytics API provides usage and cost data for the data team to pull programmatically. The Compliance API is the one for audit logs. The webinar, "Controlling Cost and Maximizing Value: Guidance for Enterprise Admins," covers these under tracking and reporting.